Claude on Google Cloud is priced by consumption, so the bill reflects how much developers use Claude in that environment. For Claude Code, the total is a product of two things: the number of tokens that tasks consume and the models that handle those tasks. Token consumption grows with task complexity and with conversation length. Each model carries its own price per token, which makes matching the model to the task a major cost control, according to Anthropic's October 27, 2026 article on Claude Code costs.